**New to Claude Cowork. If I ask it to sweep my Slack and Gmail, can it just see everything automatically?**

Not automatically. For the message sweep in Claude Cowork (a topic-grouped roundup of unread Slack, Teams and Gmail messages), you add a connector for each tool you want Claude to use. A connector is what lets Claude work directly with one of your systems. If you want Slack and Gmail swept, add a connector for each of them; Teams chats and Outlook threads are covered by the Microsoft 365 connector. Permissions and access stay in your hands, so you decide which tools are connected and what Claude is allowed to reach.